**Q: If a sector notice hasn't been set up, I assume the policy monitor warns once and then drops it from later reports?**

It keeps reporting it. The policy-monitor skill in Anthropic's claude-for-legal privacy-legal plugin tells Claude that when a regime in the regulatory footprint has no sectoral notice configured, this is a standing gap to surface on every sweep, not a one-time finding. Sweep output should include a coverage block in this form:

```
**Sectoral notice coverage:**
- [regime]: [configured notice path + last updated, or "NOT CONFIGURED — flag each sweep until resolved"]
```

Each regime therefore appears either with its notice path and last-updated date or with the NOT CONFIGURED label.